Dana is a data engineer asked to build an internal platform that joins her company's own assay results with public knowledge about genes, diseases and drugs. A colleague on the machine learning side wants biological data for training a model. Both assumed that a drug-target tool in Claude was meant only for bench scientists.

The Open Targets connector for Claude is also aimed at technical roles: bioinformaticians, data engineers, machine learning engineers and R&D IT teams. They can use it when integrating Open Targets data with proprietary datasets, when building internal data platforms and solutions, and when training models on biological data. The connector exposes the Open Targets Platform GraphQL API as read-only. If Dana works in Claude Code, she can install it with these commands, then restart Claude Code and check `/mcp`:

```
/plugin marketplace add anthropics/life-sciences
/plugin install open-targets@life-sciences
```